**Same image URL on every request, yet I got `media_content_changed`. How?**

The file behind the URL probably changed. For URL-sourced images and documents, preserved thinking on the Claude API (the check that history before a replayed `thinking` block is unchanged) compares the bytes and not the URL string. A rotated URL serving identical bytes passes. Bytes that differ from the first fetch, or a changed block, report pattern `image_url_resigned` with kind `media_content_changed`. A re-upload to the same address is worth checking.

For content referenced across turns, send a `file_id` or base64 from the very first request. Converting an earlier block from a `url` source partway through the conversation won't repair things, because that switch is itself an edit.